Piping or redirecting input into a Claude Code command can leave it unable to read the keyboard. If the organization's server-managed settings include some awaiting the user's approval, the security approval dialog can't be displayed, so the command halts with nothing changed and prints:

```text
Your organization's managed settings need your approval, which couldn't be asked for here. Run `claude` in a terminal and approve them, then run this command again.
```